The error `.type` field in the Claude SDKs (`.errorType()` in Java, `.Type()` in Go) returns the Claude API's name for the kind of failure. Its values include `"invalid_request_error"`, `"authentication_error"`, `"rate_limit_error"` and `"overloaded_error"`. These four correspond to HTTP 400, 401, 429 and 529 respectively. They are examples rather than the full set, which also has strings such as `"billing_error"`.